A team fixing history edits in a Claude API application needs two answers from its test replay: how widespread the lost reasoning is, and where in each conversation the trouble starts. The first answer is the fraction of captured conversations in which the preserved-thinking check rejected any replayed thinking block, and it serves as the migration's baseline. The second is the turn at which each conversation first broke, which points the team to the harness code that rewrote earlier content. `drop_block_probe.py` reports that turn as `first_break_turn`. Both apply to models with preserved thinking, such as Claude Mythos 5.1.